**Access token for flagged messages versus a Developer API key**

An access token for flagged messages is the credential to send for Safety Cases API message reads (requests to read a flagged message) on Claude Platform. Using a Developer API key for such a read produces a 404 error. When you switch to the token, remove any other credentials held in these two environment variables:

```bash
unset ANTHROPIC_API_KEY ANTHROPIC_AUTH_TOKEN
```